**Q: Is there a Claude plugin that handles the business side of freelancing, like clients and billing?**

Yes. Bonsai is listed as a plugin in the Claude marketplace, at claude.com/marketplace/plugins/bonsai. Its listing summarizes what it offers as "CRM, proposals, contracts, time tracking and invoices for freelancers and consultants." CRM stands for customer relationship management, meaning records of your contacts and companies. The marketplace page has an "Add to Claude" button. Once Bonsai is connected to Claude, you handle this work by asking for it, with requests such as "Add Alex Rivera at Acme as a contact" or "Log 2 hours on the Acme project."